A newsroom's shell scripts call Claude through the `ant` command-line tool, with `ANTHROPIC_BASE_URL` pointing at an office proxy. After moving to `ant` CLI 2.0.0, the scripts fail at the proxy. The operator turns on `--debug` and cannot find the `X-Api-Key: <REDACTED>` line he used to see.

Version 2.0.0 uses Claude API version `2026-10-21` and sends the key as a bearer token in the `Authorization` header. This applies to a key held in `ANTHROPIC_API_KEY` and to one piped to `--api-key-stdin`. The debug request log now shows this line in place of the old one:

```text
Authorization: Bearer <REDACTED>
```

His fix is on the proxy. When `--base-url` or `ANTHROPIC_BASE_URL` points `ant` at a proxy or gateway that reads `X-Api-Key`, change it to read the key from `Authorization`. The Claude API itself accepts either header.